**Briefing: rule R5, required pedagogical infrastructure**

*Subject:* the social studies reference of the `k12-lesson-differentiation` skill in Anthropic's repository anthropics/k12-teacher-skills. The skill adapts an existing lesson into a teacher plan and three tiered student worksheets.

*Requirement:* R5 lists four elements, and every differentiated lesson must include all of them.

1. **Formative check.** This is a concrete prompt, given mid-lesson or at the end, that gauges readiness. A tiered exit ticket satisfies it, while a note saying "monitor students" does not. It belongs in the teacher plan and on the per-level worksheet.

2. **Anchor activity.** Early finishers receive a standard-aligned task, not busywork. Examples include a further source to analyze, a "so what?" extension question, or a link to a current event. The text is addressed to students, stored in `shared.anchor_activity`, and placed in the teacher plan and on all three worksheets. Describing it in the plan without printing it is a failure.

3. **Flexible-grouping language.** The teacher plan ties tier assignments to evidence from this particular lesson and states explicitly that they can be revised according to what the formative check reveals. Static ability tracks are ruled out.

4. **Per-level misconception notes.** For each level, the teacher plan records the common disciplinary errors specific to that level, a teacher prompt, and a signal for pulling a small group. The notes are sourced from the Learning Commons Knowledge Graph when available and are drafted otherwise.

*Placement summary:* All four elements appear in the teacher plan. Two of them, the formative check and the anchor activity, also reach students on paper. The grouping language and the misconception notes are listed for the teacher plan only.